Writing a several-line instruction to a Claude Managed Agents agent from the terminal takes Alt+Enter or Ctrl+J between lines, since plain Enter submits the text at once as a `user.message` event. Stopping the agent while it runs takes Esc, which goes out as `user.interrupt`. Allowing or denying a tool call at the approval prompt produces `user.tool_confirmation`. These mappings belong to the terminal view of `ant beta:sessions connect`, in version 1.32.0 or later of the `ant` CLI.